**Q: Our teams call the Claude Tag API from C#, PHP and Ruby. Are the domain update field names identical across SDKs?**

They differ by language. In the Claude Tag API (beta, Claude Enterprise only), an update to a domain entry uses `match`, `action`, `ports`, `methods`, and `path_patterns`, which is also how Python spells them. The variations are:

- **C# and Go:** `Match`, `Action`, `Ports`, `Methods`, and `PathPatterns`
- **Java and PHP:** `pathPatterns` for `path_patterns`
- **Ruby:** `http_methods` for `methods`
- **Rust:** `request_match` for `match`

The rules are the same under every spelling. A C# update that switches `Action` between allow and block, for example, must send `Ports`, `Methods`, and `PathPatterns` with it, or the API returns `400` with no error code.